Before a Zoom Video SDK for Linux app is run, the SDK library must also be reachable under a versioned file name ending in `.so.1`. The Zoom plugin's Video SDK Linux guide (anthropics/knowledge-work-plugins) meets this requirement with a symbolic link, created from within `lib/zoom_video_sdk`, the folder that holds the SDK's libraries. The resulting link is called `libvideosdk.so.1` and targets `libvideosdk.so`:

```bash
ln -sf libvideosdk.so libvideosdk.so.1
```